The `except anthropic.APIStatusError` block around a continue request sorts failures of a message thread (beta, Claude Messages API) in hand-written Python. `code` is the value at `error.details.error_code`, and `replayed` marks a last reply that came from a replay, meaning a full resend in a new thread. The first branch turns threading off. The second re-raises unknown codes. Whatever survives proceeds, in that same turn, to a replay or to a request without `thread`.

```python
if code == "thread_unsupported_request" or (code == "thread_not_found" and replayed):
    threaded = False
elif code not in ("thread_not_found", "thread_already_continued", "thread_continue_in_flight"):
    raise
```